Agent Skill metadata is the only part of a Skill that Claude sees at startup. Agent Skills are filesystem-based packages of instructions and optional resources, and each equipped Skill contributes a short snippet, made of its name and description, that is appended to the agent's core system prompt. For a custom Skill named `pdf-processing`, the snippet looks like this:

```text
pdf-processing - Extract text and tables from PDF files, fill forms, merge documents. Use when working with PDF files or when the user mentions PDFs, forms, or document extraction.
```

The Skill's full instructions are not loaded at that point.